K-12 teachers, coaches, and district teams looking to build AI fluency can get content on the subject from Anthropic at no charge. The material includes classroom workflows, guides, and courses, and it was among the resources Anthropic refreshed for the back-to-school period in August 2026. It is offered through Claude for K-12 Academy.